A sports radio station wants its agent's match commentary to scroll onto a producer's monitor word by word. The display code is ready, yet the developer opened the event stream with empty parameters and never asked for partial text.

In the Go SDK for Managed Agents (beta namespace), partial text is requested at the moment the stream is opened, through the `EventDeltas` option. Its type is a slice of `anthropic.BetaManagedAgentsDeltaType`, so even a single value is written inside a slice literal. The value `"agent.message"` asks for the deltas, or fragments, behind live previews of agent messages:

```go
EventDeltas: []anthropic.BetaManagedAgentsDeltaType{"agent.message"}
```

With that option in place, the remaining work is assembly, which the SDK handles. The station's loop passes every event to `Accumulate` on an `anthropic.BetaManagedAgentsEventAccumulator` and, on each `event_delta`, reads the text so far from `AgentMessageText(event.EventID)`.